For the widest view of CFPB activity from a single address, the reg-feed-watcher catalog in Anthropic's regulatory-legal plugin points to the activity log, `consumerfinance.gov/activity-log/`. Major rules from the CFPB can also be found in the Federal Register. Both remarks sit in the catalog's entry for a no-auth page that carries circulars, enforcement, rules and blog posts and that includes an RSS subscription option. As of May 2026 that page was the CFPB Newsroom, at consumerfinance.gov/about-us/newsroom/.